Inherited code in an algebra-homework helper contains a lookup table that assigns a fixed number of reasoning tokens to each problem type through `budget_tokens`. The new maintainer plans to use Claude Opus 5.6 and wonders how to retune the numbers.

That table belongs to a different mode. Extended thinking is the manual `budget_tokens` mode on earlier Claude models, in which the developer sets the budget by hand. Adaptive thinking lets the model decide how much to think, and the developer steers it with the effort parameter.

Claude Opus 5.6 uses adaptive thinking, and it is always on. The maintainer's job therefore shifts from choosing token counts to choosing an effort level. On the Claude API, effort on Claude Opus 5.6 defaults to `medium`, which is what each homework request gets when no value is set.